**Session timeouts in the Zoom Cobrowse SDK**

The Zoom Cobrowse SDK has three timeout rules, as described by the `zoom-cobrowse-sdk` skill in the partner-built Zoom plugin (anthropics/knowledge-work-plugins). When an agent has waited 3 minutes for the customer, the session ends automatically. After a page refresh, there are 2 minutes to reconnect, and the session ends if reconnection does not happen in that time. Reconnection can be attempted 2 times at most, and the session ends after 2 failed attempts.